Digging through an abandoned repository, a developer at a marina finds a bot that books boat slips in desktop software. It declares `computer_20250124`, an old version of computer use, the client-side tool that gives Claude screenshots, mouse and keyboard. He hopes some cloud will run it unchanged on Claude Fable 5.2.

None will. Claude Fable 5.2 and Claude Mythos 5.2 reject `computer_20250124` everywhere, and no platform accepts it for Claude Sonnet 5.5 either. The exception on Amazon Bedrock for these three models covers a different version, `computer_20251124`, whose name is easy to misread as the same one.

Claude Fable 5.2 takes the computer toolset wherever computer use is offered, so he replaces the entry with the generally available form, which needs no beta header:

```json
{"type": "computer_toolset_20260801"}
```